**I'm new to this. If I use Claude through my Google Cloud project, do I end up with an Anthropic organization, and do I have to switch anything on?**

The answer differs by offering. Claude Models on Google Cloud (Anthropic managed), in which Anthropic operates the Claude API, gives your Google Cloud project a new Anthropic organization. Its account setup instructions cover the services to enable on the project.

Claude Models on Google Cloud (Google managed), in which Google operates Claude models as part of its Agent Platform, has no Anthropic organization at all. What it does require is the Agent Platform API, whose service name is `aiplatform.googleapis.com`, enabled on your project.